**Idempotency and the Claude Code routine fire endpoint**

The routine fire endpoint, `POST /v1/claude_code/routines/{routine_id}/fire`, offers no idempotency key, that is, no value that would mark a repeated request as a duplicate of an earlier one. Every successful request to this experimental API creates a new Claude Code session for the routine, which is a saved configuration on Claude Code on the web. As a result, a webhook caller that retries its request makes the endpoint create multiple sessions.